Five source classes are available for giving Claude a PDF or other document from C#. PDFs have `Base64PdfSource` and `UrlPdfSource`; the remaining choices are `PlainTextSource`, `ContentBlockSource` and `FileDocumentSource`. All five belong to one union in the Claude API SDK, named `DocumentBlockParamSource`. Whichever member is chosen, the content block that wraps it in the message is a `DocumentBlockParam`.

```csharp
var document = new DocumentBlockParam {
    Source = new Base64PdfSource { Data = base64String },
};
```